**Briefing: naming, configuring and tracing agents in Claude Code**

*Scope:* Claude Code versions 2.1.139 to 2.1.142. Claude Code is Anthropic's agentic coding tool. It can hand work to subagents through its Agent tool and can dispatch background sessions from agent view, the session list opened with `claude agents`.

**Identifying subagent traffic.** As of 2.1.139, API requests sent by subagents carry two headers:

```
x-claude-code-agent-id
x-claude-code-parent-agent-id
```

The OpenTelemetry (OTEL) spans named `claude_code.llm_request` include the corresponding `agent_id` and `parent_agent_id` attributes.

**Selecting a subagent.** The Agent tool picks a subagent by its `subagent_type` value. Version 2.1.140 made that match insensitive to case and to separators, so `"Code Reviewer"` resolves to `code-reviewer`.

**Configuring dispatched sessions.** In 2.1.142, `claude agents` gained flags that configure the background sessions it dispatches. Four point to directories and configuration: `--add-dir`, `--settings`, `--mcp-config` and `--plugin-dir`. Two concern permissions: `--permission-mode` and `--dangerously-skip-permissions`. The remaining two are `--model` and `--effort`.

**Permission carryover and cleanup.** From 2.1.141, a background agent started through `/bg` or `←←` keeps the permission mode that was active rather than falling back to the default. The daemon also retires empty idle background sessions left behind by `←` once 5 minutes have passed.

**Notifying a person.** Hooks, the actions configured for Claude Code events, can return a `terminalSequence` field in their JSON output since 2.1.141. It lets them ring a bell, set a window title or raise a desktop notification without a controlling terminal.